Sign in with Claude (beta) isn't available to every Claude user. Some people in Claude Enterprise organizations can't sign in with Claude, and this holds even for people who signed up that way earlier. An application that offers it should therefore give every account another way to log in, including accounts that were first created with Claude.